A failed query shouldn't end the chat or be sent to Claude a second time with the next question. The Python client in the 2026-07-28 Model Context Protocol (MCP) client tutorial handles both concerns by rolling the conversation back: when an exception escapes `process_query`, the error is printed, the messages added during that query are removed, and the prompt returns. The rollback point is the size of `self.messages` measured before the query, saved as `history_length`.

```python
history_length = len(self.messages)   # before process_query
```

```python
except Exception as e:
    del self.messages[history_length:]
    print(f"\nError: {str(e)}")
```